**`betas` in `anthropic_beta_claude_tag_bundle_target`**

`betas` is an optional List of String argument on the `anthropic_beta_claude_tag_bundle_target` resource of the Anthropic Terraform provider. Its entries are values to send in the `anthropic-beta` header. They are additions and do not replace anything: the resource always sends `experimental-claude-tag-2026-10-21`, the provider's own `betas` are sent too, and the resource-level list goes on top of both. Leaving the argument out still results in `experimental-claude-tag-2026-10-21` being sent.